The README of the Meeting Prep Agent managed-agent template, in Anthropic's anthropics/financial-services repository, ends with a warning labelled "Not guaranteed". It reads: "this pack is for the advisor, not the client. No client-facing send." The pack in question is the briefing that the agent produces before every client meeting.